When an admin switches member invites on or off for an organization, the Compliance API feed at `GET /v1/compliance/activities` logs `org_member_invites_enabled` or `org_member_invites_disabled`. Individual invites are tracked under other names. Sending an invite to a user produces `org_user_invite_sent`, and sending it again produces `org_user_invite_re_sent`. An accepted invite is `org_user_invite_accepted`, a rejected one is `org_user_invite_rejected`, and a deleted one is `org_user_invite_deleted`.